**How do I reach the server from my terminal to fix records after restoring self-hosted Claude Managed Agents on Kubernetes?**

Forward the server's port. The command relies on `$server`, which holds the name of your server's Deployment, so set that variable if it isn't set already:

```bash
server=$(kubectl -n cma-server get deployment -l anthropic.com/role=server -o jsonpath='{.items[*].metadata.name}')
kubectl -n cma-server port-forward --address 127.0.0.1 svc/$server 8400:8400
```

Leave the port-forward running. Open a second terminal, point your client at your server there, and keep using that second terminal for the remaining work. The `cma-server-admin` commands for listing, revoking, and creating environment keys then use `http://127.0.0.1:8400` as their base URL.